**Isn't `channel_binding=require` always safe to leave in?**

*It's in our standard connection template, so I assumed it could stay. We're upgrading self-hosted Claude Managed Agents, and the servers no longer log in to the database with a password.*

In your case it has to go. A self-hosted Claude Managed Agents database connection string can't carry `channel_binding=require` when the login uses a token or any other method besides a SCRAM password. If it stays, the server doesn't start after the upgrade, and that's true for every release you might be coming from.

Look at the login method for each connection string in your database settings. Wherever it isn't a SCRAM password, delete the parameter in the new release's files.